# Feedback Synthesis in Claude Cowork

Product teams collect customer feedback from support tickets, surveys, sales calls and interviews, and roadmap planning needs that material reduced to a few ranked points. The Claude Academy use case "Feedback synthesis to prioritized themes" covers this job. It is a workflow of about 10 minutes in Claude Cowork that groups customer feedback into themes, counts and quotes each one, and ends with a one-page Voice of Customer (VoC) brief, a summary of what customers are saying that is written for roadmap review.

## The Product Management plugin

A plugin in Claude Cowork comes with skills, which are invoked by slash names such as `/synthesize-research`. The Product Management plugin is meant for writing feature specs, planning roadmaps, synthesizing user research faster, keeping stakeholders updated and staying ahead of the competitive landscape. It ships with `/synthesize-research` and other discovery skills as a starting point, already structured to cluster raw signal into themes and rank them.

Two of its skills bear on roadmap work:

- `/synthesize-research` takes user research from interviews, surveys and feedback and turns it into structured insights.
- `/roadmap-update` updates, creates or reprioritizes a product roadmap.

## The plugin is optional

Feedback synthesis does not depend on the plugin. Where an admin manages plugins and the Product Management plugin is not available yet, the user skips that setup step. A plain prompt asking Claude to read the feedback, cluster it into 5 to 7 themes and write the one-page brief works without it.